Arjun is building an admin dashboard and wants a small badge beside each Claude artifact showing how widely it is shared. He needs the exact set of values to design for.

The `claude_artifact_sharing_updated` activity in the Compliance API feed (GET `/v1/compliance/activities`) has an `audience` array describing the artifact's own sharing after the change. Every entry has one of three types. `organization` means visible to the owning organization. `users` means visible to an explicit allowlist of users. `anyone_with_link` means anyone with the link, including anonymous viewers, so the artifact is shared to the open internet.

```python
BADGES = {"organization": "Whole org",
          "users": "Named users",
          "anyone_with_link": "Open internet"}
badges = [BADGES.get(e.get("type"), "Unknown") for e in activity["audience"]]
```

The Python loops over entries because `audience` is an array, which can also be empty.